`hookSpecificOutput.sessionTitle` was added to Claude Code's `UserPromptSubmit` hooks in version 2.1.94, released April 7, 2026. The field let a hook of that type set the title of the session. `UserPromptSubmit` was the hook event named for this addition, and the field's path is:

```
hookSpecificOutput.sessionTitle
```